**Claude's streamed thinking shows up in big lumps. Is my client buffering?**

*So I'm streaming thinking summaries from the Claude API with the Python SDK, printing each `thinking_delta` with `end="", flush=True`. I expected a steady trickle, but I get nothing for a while and then a whole paragraph. Did I mess something up?*

Lumpy delivery on its own does not point to a mistake in your code. Streamed thinking, here the summary of Claude's reasoning that you requested with `"display": "summarized"`, comes in bursts. It can land as large chunks separated by pauses, so your interface should tolerate gaps and uneven sizes. On Claude Opus 5.6 and Claude Sonnet 5.6 there is a further effect: the summary only arrives once the reasoning has ended.